Product descriptions for a handmade-ceramics shop are generated by a GitHub Actions workflow that calls Claude. The shop's developer wants Claude Platform to trust GitHub's own workflow tokens but does not know which address identifies GitHub as the signer.

The address is `https://token.actions.githubusercontent.com`. It becomes the `issuer_url` of a federation issuer, the Workload Identity Federation (WIF) resource that registers an OIDC identity provider with the organization. GitHub Actions is registered with `jwks={"type": "discovery"}`, the option for providers that serve `/.well-known/openid-configuration` at the issuer URL. With an `org:admin` OAuth token, the Admin API call in the Python SDK is:

```python
client = anthropic.Anthropic()

issuer = client.organization.federation.issuers.create(
    name="github-actions",
    issuer_url="https://token.actions.githubusercontent.com",
    jwks={"type": "discovery"},
)
```

Workflow tokens act as a service account only through a federation rule whose match conditions they satisfy, so a rule is the next thing to create.